**Partner-built plugins for Cowork**

Slack by Salesforce, LSEG, S&P Global, Apollo, Common Room, and Tribe AI are among the companies that had built plugins for joint customers as of Anthropic's February 24, 2026 announcement about Cowork and plugins. Plugins, in Anthropic's terms, turn Claude into specialized agents for particular roles and departments. Anthropic presented these partner plugins as something joint customers could explore.